**When an account plugin shows up in the terminal**

Two conditions decide whether a plugin on someone's claude.ai account appears in their Claude Code terminal session: the version must be Claude Code v2.1.273 or later, and the member must sign in with that claude.ai account. Cowork also gets the account's plugin. Delivered this way, it is called a synced plugin. If a Team or Enterprise organization has developers whose terminal sessions have no claude.ai account sync, Claude Code managed settings are the way to reach them.